**Which request shape retrieves a memory store on your platform?**

Retrieving a Claude Managed Agents memory store (a named container for agent memories) is a beta Claude API call whose host and authentication depend on the platform. The endpoint accepts three optional headers: `anthropic-version` (string), `anthropic-beta` (array of AnthropicBeta) and `anthropic-workspace-id` (string). All three sample calls below send `anthropic-version: 2026-10-21` with `anthropic-beta: agent-memory-2026-07-22`.

**Calling Anthropic directly?** Use `api.anthropic.com` with your API key as the bearer token.

```bash
curl https://api.anthropic.com/v1/memory_stores/$MEMORY_STORE_ID \
    -H 'anthropic-version: 2026-10-21' \
    -H 'anthropic-beta: agent-memory-2026-07-22' \
    -H "Authorization: Bearer $ANTHROPIC_API_KEY"
```

**Working on Claude Platform on AWS?** Sign the request with AWS SigV4 and name the workspace in the `anthropic-workspace-id` header.

```bash
curl https://aws-external-anthropic.$AWS_REGION.api.aws/v1/memory_stores/$MEMORY_STORE_ID \
    -H 'anthropic-version: 2026-10-21' \
    -H 'anthropic-beta: agent-memory-2026-07-22' \
    --aws-sigv4 "aws:amz:$AWS_REGION:aws-external-anthropic" \
    --user "$AWS_ACCESS_KEY_ID:$AWS_SECRET_ACCESS_KEY" \
    -H "x-amz-security-token: $AWS_SESSION_TOKEN" \
    -H "anthropic-workspace-id: $ANTHROPIC_AWS_WORKSPACE_ID"
```

**Working on Google Cloud (Anthropic managed)?** Place the project and workspace IDs in the URL, and pass a gcloud access token as the bearer token.

```bash
curl https://claude.googleapis.com/v1/projects/$ANTHROPIC_GOOGLE_CLOUD_PROJECT/locations/global/workspaces/$ANTHROPIC_GOOGLE_CLOUD_WORKSPACE_ID/invoke/v1/memory_stores/$MEMORY_STORE_ID \
    -H 'anthropic-version: 2026-10-21' \
    -H 'anthropic-beta: agent-memory-2026-07-22' \
    -H "Authorization: Bearer $(gcloud auth application-default print-access-token)"
```

The workspace is the clearest difference among the three samples. AWS carries it in a header, Google Cloud carries it in the path, and the direct call to `api.anthropic.com` names no workspace at all. Every URL ends in the same `/v1/memory_stores/$MEMORY_STORE_ID`.